One engineer at a craft brewery chain wants the taproom inventory assistant to pick up improved instructions as soon as they exist. Another wants nothing to change under the bar managers' feet. They are arguing over a single setting as though it had to be the same everywhere.

Both get their way, in different environments. The instructions are an Agent Skill (a directory with `SKILL.md` and bundled files) used through the Claude API, and the recommended versioning strategy splits in two:

- **Production:** pin each Skill to a specific `version`.
- **Development and testing:** use latest versions, so changes are validated before they are promoted to production.

A request that omits `version` runs the latest version. That suits the brewery's test environment, where fresh uploads should be exercised. In production it would let any workspace member's upload alter the live assistant at once.